Maintaining a sidecar, a config file and a shared volume just to pass one token around feels heavy to the two engineers behind a board-game rules explainer. They would like the app to fetch its own identity and never write it to a file.

Workload Identity Federation supports this through a token provider. It is a function, passed to the Anthropic SDK, that fetches the JWT-SVID from the Idira Secure Workload Access (SWA) Agent. The JWT-SVID is the short-lived token carrying the workload's SPIFFE ID, and with a provider it stays in memory, so spiffe-helper is no longer part of the setup.

Two conditions apply. The function depends on a third-party SPIFFE library, such as the `spiffe` package in Python, and the option isn't available in every language. The federation rule must also match the workload's own SPIFFE ID.